Marta leads a small team whose backend strings several Zoom API calls together, and she wants a short checklist for reviewing how the code handles permissions. The authorization-patterns reference in the partner-built Zoom plugin, found in Anthropic's knowledge-work-plugins GitHub repository, gives her six best practices:

1. Validate upfront: check all permissions before starting a chain.
2. Fail fast: return clear errors naming the required scopes.
3. Graceful degradation: skip optional steps instead of failing entirely.
4. Audit logging: record every authorization decision.
5. Principle of least privilege: ask only for needed scopes.
6. Token caching: cache token info to avoid repeated validation calls.

A scope is a permission attached to an OAuth token, such as `meeting:read`. The reference notes that these are patterns for the developer's own application, not Zoom's internal authorization mechanisms, so Marta applies the list to her team's backend code.